When someone wants a fraud sweep over Medicare or Medicaid claims, a search for billing anomalies, a screen for fraud, waste and abuse (FWA), or a set of investigation referrals from a claims dataset, Anthropic's healthcare repository on GitHub has a skill built for that request. The deliverable is a ranked list of referrals, each fully cited, prepared for a special investigations unit (SIU) or program-integrity team. That skill is called `fraud-detection`, and it is defined in `plugins/healthcare/skills/fraud-detection/SKILL.md` in anthropics/healthcare.